**Q: Which apps could be embedded in Claude at launch? Was Figma one of them?**

Figma was not named in the starting group. When Anthropic announced embedded apps in Claude on November 10, 2026, it said it was starting with a small group of tools from its directory, including Asana, Canva, Carta, Dropbox, monday.com, Smartsheet, Vercel and Webflow. It also described Adobe, Atlassian, Box, HubSpot and Notion as tools available in Claude that day. Figma came up separately: Anthropic said that Figma, Harvey and Shopify were also building integrations, and it encouraged other developers to do the same.